Debug details seemed useful, so a developer at a courier startup filled the explanation for each blocked Claude request with matched patterns, rule versions and, at the very bottom, a sentence of advice. Support agents report a wall of text with no advice in it.

The explanation is the `deny_reason` that an AI security server returns in Inference hooks. This feature, limited to Claude Enterprise organizations, has Anthropic send each governed request to a company's HTTPS endpoint for an allow or deny verdict. The reader of `deny_reason` is the end user whose request was blocked, and the text is truncated at 500 characters. The advice fell past that limit.

He should write for the agent, stay within 500 characters, and say what to change. The debug details can go in his own verdict record, stored with the `reference_id` that the server returned.